The `production_work_orders` tab in the claude-for-manufacturing plugin's consolidated dataset has nullable columns that the contract forbids misreading. A null actual-cost column, such as `actual_material_cost` or `actual_labor_cost`, means that cost is not on file for the work order. The `quote-build` skill then uses the next rung for that line and says so, and it never reads the null as zero cost. A null `sales_order` makes commitment impact for the work order "not traceable: the source holds no work order to sales order link". The link is never guessed from part and customer.